**`parse` and `parsed_output` on threads in Python, TypeScript and Ruby**

`thread.parse(...)` sends back a parsed structured output result in the Python and TypeScript SDKs for Claude, on the helper for message threads (beta header `message-threads-2026-08-12`). Ruby takes another path: `thread(...)` receives the option below, and the result is read from `reply.parsed_output`.

```ruby
output_config: {format: MyModel}
```

Whichever language you use, the output format is part of creating the helper, and later turns have no way to replace it.